**Design note: which decisions stay with the user in Claude Duet**

Claude Duet, a research preview for invited Pro, Max, and Ultra users in the US, India, Indonesia, Brazil, and Japan, acts inside a person's connected apps and starts some work unprompted. Several decisions remain with the person.

*Consequential actions.* Claude Duet is designed to ask before it sends a message, makes a payment, signs a document, or deletes anything. Requests reach it as typed or voice messages, and it lets you know when something needs you.

*Unprompted work.* Each morning Claude Duet reviews your email and calendar and selects what most needs your attention for a brief. It can begin the first steps, such as drafting replies, and those drafts are for you to review. As the day goes on it reports on what it's doing and follows up on quiet threads.

*Task completion.* Claude Duet may suggest that a task looks finished, but only you can mark a task as completed. The **Tasks** tab lists what it is working on and highlights the tasks waiting for your input. A post in the main thread signals that a task is done or that a decision is yours to make.

*App access.* Every connection to an app is started by you, and any app can be disconnected at any time. Disconnecting has a limit worth knowing. It stops Claude Duet from accessing the app from that point on, but memory of past information from earlier conversations is kept. If you disconnect Slack on Friday, Claude Duet can no longer reach Slack, yet its memory of Slack information from earlier conversations remains.